Ines, who supports a sales operations team, pasted her company's short link for the CRM tool server into the app's configuration. The link opens fine in a browser, where it forwards to a different hostname, but the app doesn't follow it.

An `http` or `sse` entry in `managedMcpServers` for Claude Desktop on 3P (third-party) requires `url`, the HTTPS endpoint of the remote MCP server. It has to be the final address. The app follows a redirect only if it adds or drops a slash at the end, so a forward to another host or path is not followed. Ines replaces the short link with the address where it lands:

```json
{
  "name": "crm",
  "transport": "http",
  "url": "https://crm-tools.example.com/mcp"
}
```